Did the overnight job actually happen? A developer at a solar-panel monitoring firm hears that question whenever a customer report seems late. His Claude agent works on a recurring timetable, and he has started sketching a shared spreadsheet where someone would note each time it went off.

That record already exists when the job is a scheduled deployment in Claude Managed Agents, because a scheduled deployment keeps a history of its runs. The run history is where he checks on past runs.

If he declares the deployment as a file and applies it with `ant apply` (`ant` CLI 1.30.0 or later), the lockfile `claude-lock.json` answers a different question. It records the ID of the resource each file created, plus the organization and workspace. Committing it makes the next `ant apply` update the same deployment instead of creating a new one.